Paying more is sometimes what buys a shorter wait, and a user choosing among changes to a Claude application needs to see the dollars beside the seconds. For a user who cares about time and money alike, no table leaves either out: latency gets a column and cost gets another, in all of them. The rule belongs to the claude-api skill's `latency-optimize` workflow, which also shows, next to any result that depends on extra spend, what the changes adding no cost achieve alone.